Should outside edits to a Terraform-managed Claude Tag channel be prevented or preserved? To prevent most of them while the provider keeps working, ask an organization owner to turn on Claude Tag read-only mode. To preserve edits to one setting, such as instructions changed in claude.ai or Slack, name that setting in the resource's `lifecycle` block. An omitted setting is still cleared by the first apply, where this has no effect. The Claude Tag API is in beta for Claude Enterprise organizations only.

```hcl
lifecycle {
  ignore_changes = [settings.instructions]
}
```